A front-end developer is building a form where colleagues type a new label for one of the team's Claude API keys. She needs validation rules for the text box: whether it may be blank and how long the text may get.

Her form will call the Claude API's Update API Key endpoint, `POST /v1/organizations/api_keys/{api_key_id}`, where the `name` body parameter sets the name of the API key. The parameter is optional and takes a string or null. A string must have a minimum length of 1 and a maximum length of 500. An empty string falls below the minimum, so her form should reject it, and it should also stop any entry longer than 500. When a colleague does not want to rename the key, the form can leave `name` out of the request.

```json
{"name": "Developer Key"}
```